claude-md-improver is a skill in the CLAUDE.md Management plugin, found at `plugins/claude-md-management` in the GitHub repository anthropics/claude-plugins-official. It audits, evaluates and improves the CLAUDE.md files across a codebase, with the stated aim of ensuring that Claude Code has optimal project context. The work runs in a fixed order. The skill scans for all CLAUDE.md files, evaluates their quality against templates, outputs a quality report, and only then makes targeted updates to those files.